"System prompt", among the reference materials for Claude Sonnet 5, points to https://platform.claude.com/docs/en/release-notes/system-prompts/claude-sonnet-5. The prompt published at that address is the one Claude Sonnet 5 uses on claude.ai and in the Claude apps. The URL ends in `claude-sonnet-5`, the same string that serves as the model's ID on the Claude API.